**The `refresh_token` grant in sign-in with Claude**

The `refresh_token` grant is how an app refreshes in signing in with Claude, a beta service on Claude Platform. It is a token request that includes these parameters:

| Parameter | Value |
| --- | --- |
| `grant_type` | `refresh_token` |
| `refresh_token` | The app's refresh token |

An app sends it when it needs a current ID token, for example to check that the person's access hasn't ended. Sign-in has its own refresh rules. They replace the general OAuth refresh rules, which cover billing connections only.